`claude-sonnet-5-6`, the Claude API model ID for Claude Sonnet 5.6, comes with five conditions on Messages API requests. Violating any one of them can produce a 400 error.

1. `thinking` is either absent or has the type `"adaptive"`.
2. Content that precedes thinking blocks sent back to the model is left as it was.
3. Tool choice is `auto` or `none`.
4. `temperature`, `top_p` and `top_k` do not appear.
5. The final entry in `messages` is not a prefilled assistant turn.